Two switches in Claude.ai's Organization settings, one for skills and one for code execution, should both be on before a skill ZIP is uploaded for the organization. An Organization Owner on a Team or Enterprise plan reaches them by typing "Skills" into the Organization settings search and choosing the top result. This check is the preparation step for adding the Instrument Data to Allotrope skill.